The `/claude-api hillclimb` flow distinguishes a runnable eval from a trustworthy one. An eval script for a Claude-powered app can execute and print a score while its harness, the machinery that runs and grades the cases, reports something false. The harness therefore has to be proven sound before round 1 of the improvement loop. Climbing on a broken measurement is worse than not climbing at all: the developer "improves" an artifact, declares victory and ships nothing.